Twenty-five charts are required for a report produced with Anthropic's initiating-coverage skill, and every one serves a particular purpose in Task 5. Once the mandatory charts exist, Claude is instructed to create the rest of the required list, which is organized under Investment Summary, Financial Performance, Company 101, Competitive & Market, Scenario Analysis and Valuation. That instruction is Step 4 of Task 4, Chart Generation, in the equity-research plugin of anthropics/financial-services.